**Plan approval in Claude Code hooks: which fields still matter?**

*My old hook inspects `allowedPrompts` when Claude finishes planning, to see which commands get pre-approved. Is that still how it works?*

No. `allowedPrompts` is deprecated: Claude Code still accepts the field on the `ExitPlanMode` tool but ignores it, so it has no effect. `ExitPlanMode` is the tool that presents Claude's plan and asks the user to approve it before Claude leaves plan mode. Claude saves the plan to a file first, and your hook gets both the text and the location in `tool_input`. The `plan` string holds the Markdown content, such as `"## Refactor auth\n1. Extract..."`, and `planFilePath` holds the path, such as `"/Users/.../plans/refactor-auth.md"`. Base your hook on those two fields.